**Q: So what's the thinking behind web-artifacts-builder? I saw the name and I'm curious why Anthropic bothered making it.**

It started from a hypothesis, described in Anthropic's November 12, 2025 article "Improving frontend design through Skills." A human developer allowed only one file of HTML, CSS and JS could be expected to build only very basic frontends. The authors reasoned that Claude would likewise produce more impressive frontend artifacts (the interactive content shown alongside a claude.ai chat) if instructed to use richer tooling. The resulting web-artifacts-builder skill draws on Claude's ability to use a computer. It guides Claude to build artifacts from multiple files with modern web technologies like React, Tailwind CSS and shadcn/ui.